**I searched the settings response for "Claude Tag" identifiers and found nothing. Where are they?**

Search for `claude_in_slack_` instead. The Compliance API's GET `/v1/compliance/organizations/{organization_id}/settings` endpoint reports these Claude Tag settings under that prefix, as booleans:

- `claude_in_slack_enabled` (admin label "Claude Tag") reports whether members can use Claude Tag.
- `claude_in_slack_direct_messages_enabled` ("Allow direct messages") reports whether members can send Claude Tag direct messages.
- `claude_in_slack_verified_domain_required` ("Restrict to your verified domains") reports whether a member's Slack email address has to be on a verified domain before they can connect Slack to their Claude account in this organization.

Admin labels can change and can differ between organizations, so scripts should match on the names.